An identity administrator at a retail chain has moved past a shared key and wants each employee to sign in to the desktop app with a work account. The Azure portal shows several long IDs, and he isn't sure which belong in the configuration.

For Entra ID sign-in to Microsoft Foundry, Claude Desktop on 3P (Claude Desktop configured for a third-party inference provider) needs two of them. Both come from the Entra ID app registration that has the Cognitive Services scope, and both keys are strings available since version 1.9255.0.

| Key | Value | Field label |
| - | - | - |
| `inferenceFoundryTenantId` | Directory (tenant) ID | **Entra ID tenant ID** |
| `inferenceFoundryClientId` | Application (client) ID | **Entra ID client ID** |

With both set and `inferenceCredentialKind` at `interactive`, the app shows a **Sign in with Microsoft** page at first launch. The default device-code sign-in requires the registration to allow public client flows.